**Q: I'm adapting the Claude Cookbook's orchestrator-workers example for my own project, and I'm not sure what to tell the models that do the actual writing. What does the recipe send them?**

Those models are the workers, and each one receives the Python template `WORKER_PROMPT`, filled in for its subtask:

```python
WORKER_PROMPT = """
Generate content based on:
Task: {original_task}
Style: {task_type}
Guidelines: {task_description}
Return your response in this format:
<response>
Your content here, maintaining the specified style and fully addressing requirements.
</response>
"""
```

Three placeholders supply the full context. `{original_task}` is the request as the user made it, while `{task_type}` and `{task_description}` are the style and guidelines that the orchestrator (the planning LLM) chose for this worker. The content must go inside `<response>` tags, since that is the part `FlexibleOrchestrator` extracts as the worker's result.